When a skill works on your computer but a cloud thread in your Claude project doesn't have it, the cause can be that the skill is installed only locally. Cloud threads, the cloud sessions Claude starts for each project task, load the skills turned on at the account level. The fix is to enable the skill for your claude.ai account. Some threads in a self-hosted environment are left out of this and won't load it. The Projects feature is a public beta for Pro, Max, Ultra, Team, and Enterprise plans.